**Q: I run a small company on Claude and I'm tired of emailing skill files to everyone. Can I push them out centrally, and does my plan support that?**

Yes, if your organization is on a Team or Enterprise plan. Those two plans include organization-wide skill management, which lets an organization owner provision skills for everyone. Provisioning means adding a skill once at the organization level so that approved workflows and capabilities reach all members from a single place. The controls are in Claude under Organization settings > Plugins & skills. One part is narrower than the rest: handing skills to only a specific group of users, by way of a plugin, is an Enterprise plan feature.